**Q: I'm storing Claude plugin marketplaces in our database. What basic identifying fields does the Plugins API return, and should I handle renames?**

Each object returned by `GET /v1/organizations/plugin_marketplaces` carries these basics:

- `type`: always `plugin_marketplace`.
- `id`: a string with the prefix `marketplace_`, such as `marketplace_01HxQ3v9KpZ2mTn8RwLc4Ys7`.
- `created_at`: an RFC 3339 timestamp, such as `2026-03-14T09:26:53.589793Z`.
- `owner`: the organization, or the member when it is a personal marketplace.
- `name`: a string such as `engineering-tools`.

Rename handling isn't needed, because `name` stays fixed for as long as the marketplace exists. An organization-owned marketplace shows `"owner": {"type": "organization"}`. The same object also includes `source`, `default_installation_preference` and the synchronization fields `sync_status`, `last_sync_ended_at` and `last_sync_read_sha`.